**Read-only attributes of `anthropic_beta_organization_webhook`**

The `anthropic_beta_organization_webhook` data source in the Anthropic Terraform provider (public beta) represents an organization-owned webhook endpoint and has these read-only attributes:

- `created_at`
- `description`
- `disabled_reason`
- `enabled_events`
- `id`
- `name`
- `state`
- `updated_at`
- `url`

Both timestamps, `created_at` and `updated_at`, are in RFC 3339 format. The `name` and `description` attributes are empty strings when none was given.